The default setting for parallel tool use in the Claude API is on. Parallel tool use means that Claude may request multiple tools within one response, and supported models such as `claude-opus-5-6` and `claude-sonnet-5-6` can do so without an opt-in. Each request for a tool is a `tool_use` block. When Claude calls tools, the response carries a `stop_reason` of `tool_use`, and its single assistant turn can hold several `tool_use` blocks. Multiple calls are possible in any such turn but are not guaranteed.